**I pointed a Claude API OpenTelemetry destination at our collector and got "Invalid address". A colleague once saw "Temporary DNS failure". Aren't those just two names for the same DNS problem?**

They have different likely causes. A destination is the OTLP endpoint that the Claude API delivers spans to, and both errors concern its hostname.

"Invalid address" indicates that the hostname doesn't exist or doesn't resolve to a public IP address. Check the spelling, and check that the name resolves to a public address.

"Temporary DNS failure" indicates that the lookup of the hostname itself failed, for instance because the hostname's DNS server returned an error.

The API retries the delivery later, a limited number of times, after either error.